Dalia maintains a Claude Code mod for her team, and after every edit she opens a fresh session, signs in, and types commands by hand to see whether anything broke. On a train with no connection she can't do even that.

The `claude plugin test` command replaces this routine with automated tests that run from the shell. A test loads the mod, sends events through its hooks (the handlers the mod registers for events) the way Claude Code would, and checks what the hooks did. It needs no session, no sign-in, and no network, so Dalia can catch a problem before it reaches a session.

She writes her tests with the test kit from the `claude-code/testing` module and runs them from her mod's directory:

```bash
claude plugin test
```